Three messages reach a bike repair shop in one morning. One says only "You fix e-bikes?" Another describes a gearing fault over three paragraphs. The shop's mechanic has already answered the third by hand. The owner wants to know how an assistant would treat each.

The speed-to-lead skill in Anthropic's Small Business plugin gives Claude two rules that cover these cases. The first is to match the prospect's register, meaning how briefly or fully they write. A three-word inquiry gets a short reply, and a detailed one gets a fuller answer, though every reply still stays under 100 words.

The second is "Never reply under a human's response." Claude is told to check the thread first. So the e-bike question gets a brief reply, the gearing fault gets a fuller one, and Claude adds no reply beneath the mechanic's.